Amara runs IT support for a school district. Her ticket router gives Claude three functions (open a hardware ticket, open a software ticket, escalate) and needs one of them used for every message, though which one depends on the problem. Naming a single function would be too rigid, and leaving the decision open permits plain-text replies.

The Claude API covers this middle case with the `any` option of the `tool_choice` parameter. It tells Claude that it must call one of the provided tools while letting it pick which. In Python:

```python
tool_choice={"type": "any"}
```

Like type `tool`, `any` is a forced mode. Claude Haiku 5.5 accepts it, whereas Claude Opus 5.5, Claude Sonnet 5.5 and Claude Fable 5.1 reject it with a 400 error. On those models the alternatives are `auto` with an explicit instruction naming the tool, `"strict": true` in the tool definition, or structured outputs (`output_config.format`).